**Getting from a C# message union to the class for its role (Claude API, v13)**

Producing a changed version of a message takes an extra step in the C# `Anthropic` SDK v13 (API version `2026-10-21`). The union's `Role` and `Content` aren't settable, so `with` goes on the role-specific class. If you only need to know the role, a comparison is enough, with `BetaMessageParamRole` in beta code:

```csharp
// v12
if (message.Role.Value() == Role.Assistant) { }

// v13
if (message.Role.Value() == MessageParamRole.Assistant) { }
```

When you need the class itself, call `Switch`, `Match`, or one of `TryPickUser`, `TryPickAssistant`, and `TryPickSystem`.